**Q: How can I tell which Claude Code telemetry events came from a subagent, and why does the ID on my trace span look slightly different?**

From Claude Code v2.1.310, OpenTelemetry events carry `agent_id`, the identifier of the subagent that raised the event, such as `a3f2c1b4d5e6f7a80`. Events with it include a subagent's API and tool events, its `assistant_response` events, and `subagent_completed` for the finished subagent. It is absent on main-session events and on in-process teammate events, so a missing value doesn't prove the main session raised the event. Metrics never carry it.

The subagent's span `agent_id` is either the same value or a form with a label added after the leading `a`, as in `acompact-3f2c1b4d5e6f7a80`. Allow for that label when joining spans to events.